**Q: I want my Zoom app to export a whiteboard, check when the export is ready, and then download it. Do I need three different OAuth scopes?**

No, two scope names cover all three calls. The partner-built Zoom plugin in Anthropic's knowledge-work-plugins repository has an oauth skill whose granular OAuth scopes reference, `granular-scopes.md`, matches each Zoom API endpoint to the scopes (permission strings) listed for it. For "Create whiteboard export" it gives `whiteboard:write:export` or `whiteboard:write:export:admin`. The two later steps, "Get whiteboard export generation status" and "Download whiteboard export", share one pair: `whiteboard:read:export` and `whiteboard:read:export:admin`. So the write scope starts the export, and the read scope serves both the status check and the download.